Claude Cowork, in Anthropic's Founder's Playbook, runs the operational layer of enterprise support for a Scale-stage startup. That covers ticket routing, escalation workflows, documentation updates triggered by product changes, renewal tracking and the reporting cadences that enterprise customer success relies on. The playbook says that Claude, Claude Code and Claude Cowork together give a small team the support posture of a much larger organization, which is what signing a multi-year enterprise contract requires the startup to demonstrate.